**MCP tools that never show up**

Tools absent only at the start of the first turn point to a slow connection, and they arrive later unaided. Tools still absent several turns in call for a different question. In a Claude Code self-hosted environment (cloud sessions on your own runner, public beta for Team and Enterprise plans), the server may not have made it into the session. For instance, a server added with `claude mcp add` but without `--scope user` is written under a per-directory key that the runner doesn't seed. The next step is to check whether the server reached the session.